A shared pipeline skill in Claude Science is a saved set of analysis steps that one person has shared with teammates on a Team or Enterprise plan. Teammates who turn the skill on can ask Claude to run it, and they receive the author's updates. Running it on their own compute has an extra requirement: a copy of the skill's scripts must be on that machine.